**What the session tool runner takes over and what it leaves behind (Claude Managed Agents, TypeScript)**

A custom tool is declared on a Managed Agents agent and executed by client code. The TypeScript SDK's session tool runner, in the `client.beta` namespace, can take on that execution. The table compares a client that does everything in its own event loop with one that adds the runner.

| Job | Event loop alone | Event loop plus runner |
|---|---|---|
| Execute allowed custom tool calls | loop | runner |
| Send the tool results | loop | runner |
| Send the `user.message` | loop | loop |
| Display the agent's messages | loop | loop |
| Send `user.tool_confirmation` | loop | loop |

The runner reconnects on its own, but the bottom three rows never move to it, so both pieces run at the same time.

Tools are described to the runner with `betaZodTool`. `inputSchema` is a Zod object, `run` is an async function that returns the result, and `name` repeats the name of the custom tool on the agent.

```typescript
import { betaZodTool } from "@anthropic-ai/sdk/helpers/beta/zod";
import { z } from "zod/v4";

const runTests = betaZodTool({
  name: "run_tests",
  description: "Run the test suite",
  inputSchema: z.object({ test_path: z.string() }),
  run: async () => "All 42 tests passed.",
});

const runner = client.beta.sessions.events.toolRunner(session.id, { tools: [runTests], maxIdleMs: 0 });
```

One custom call can involve both sides. When an `agent.custom_tool_use` event has `evaluated_permission` set to `"ask"`, the loop confirms or denies it, using the branch that already serves `agent.tool_use` and `agent.mcp_tool_use`. Executing the tool stays with the runner, and the loop should not call it.

Install the latest `@anthropic-ai/sdk` before relying on this arrangement, because an older runner can run a call that was denied.